**Giving skill arguments names in Claude Code**

A Claude Code skill body can refer to its inputs as `$issue` and `$branch` in place of the indexed forms `$0` and `$1`. The names are tied to position: whichever name is listed first takes the first argument, and the next name takes the second. You declare them in the `arguments` list in the frontmatter of `SKILL.md`:

```yaml
arguments: [issue, branch]
```

Here the first value passed fills `$issue` and the second value fills `$branch`.